**Q: If a session sits at `requires_action` for ten minutes, will the `ant` worker's idle timeout give up on it? And can the timeout be disabled?**

It won't, because idle time with a `requires_action` stop reason doesn't count toward the limit. For self-hosted Claude Managed Agents (beta), `--max-idle` sets how long the `ant` CLI worker waits while a session is idle. When the wait runs out, `ant beta:worker run` exits, and `ant beta:worker poll` moves on to the next work item.

The default is `60s`, and `0` turns the timeout off:

```bash
ant beta:worker poll --max-idle 0
```

A poller that uses an `--on-work` script ignores this flag. In that setup, give it to the `ant beta:worker run` command that your script starts.